Lucía builds a Model Context Protocol (MCP) server and wants to mark who a piece of output is meant for and how important it is. She has been adding homemade labels to the text.

The MCP specification already has content annotations, which declare the intended audience and priority of a piece of content. The MCP roadmap of 2026-11-16 says that applying them to tool results and resources could resolve the visibility confusion described in SEP-2200, a Specification Enhancement Proposal.

Two cautions apply before she relies on them. Most implementers haven't adopted the annotations and may not know their purpose. The roadmap also says deprecation should be considered if they turn out not to be useful. This question sits with the forming Core Primitives Working Group as the "primitive annotations" item, which is a plan and may shift.